**The user told my coordinator which date range to analyze, but the subagent behaved as if it had never heard of it. It also didn't have a tool the coordinator has. Bug in Claude Managed Agents (beta)?**

Both are by design. In a multiagent session each agent runs in its own thread, a context-isolated event stream. Threads share the container and filesystem, but not conversation history or tools. The subagent never saw the user's message about the date range, because that message lives in the coordinator's history.

A subagent's model, system prompt, tools, MCP servers and skills come from its own agent config, so the missing tool has to be added there. As for the date range, the coordinator must state it in the delegated message or write it to disk.